**How can I see whether Anthropic has limited one of my users?**

*Is there something on a Claude API user profile that shows limits Anthropic has placed on that user? My responses don't seem to include it.*

Look for the `enforcement_actions` array on the `BetaUserProfile` object, which the beta `POST /v1/user_profiles` endpoint returns. It lists the enforcement actions currently open on the profile. Each entry has a `type` of either `restriction` (Anthropic has limited how it serves the end user) or `ban` (Anthropic has stopped serving them where the ban applies). When nothing is open, the array is empty.

A missing field means something different from an empty array. Under the `user-profiles-2026-09-04` and earlier beta headers, `enforcement_actions` is absent, so check which beta header your requests send.